Claude Fable 5.2 is identified on the Claude API as `claude-fable-5-2`. A migration from Claude Fable 5.1 opens by putting this ID where `claude-fable-5-1` used to be. The Python edit, shown before and after:

```python
model = "claude-fable-5-1"  # Before
model = "claude-fable-5-2"  # After
```

A review of history editing, model switches, computer use, the advisor tool and evals comes after this edit.